One inch is written as 1440 when laying out a Word page with the `docx` JavaScript library. The docx-js.md tutorial in Anthropic's Resume Generator demo treats that as the standard margin and applies it to all four sides of the page:

```javascript
properties: { page: { margin: { top: 1440, right: 1440, bottom: 1440, left: 1440 } } }
```

This object sits beside `children` inside an item of the `sections` array passed to `new Document`, and the setting it controls is the page `margin`.